# Practice problems: Claude Sonnet 5.5 requests, reminders and search

**1.** A Go service calls Claude Sonnet 5.5 at `medium` effort with `between_tools`, the setting that skips up-front thinking. A developer sets `Display` to `"updates"`, hoping to see summaries of the notes the model writes between tool calls. What happens?

*Answer.* The request returns a 400 error, because `between_tools` accepts no `thinking` field except `type`. Removing `Display` loses nothing, since the progress-update `thinking` blocks already hold summaries in this mode.

**2.** A Ruby app uses adaptive thinking and wants the same summaries. What must it send?

*Answer.* It sets `display_`, the Ruby name for `display`, to `"updates"` and includes `thinking-display-updates-2026-08-18` in the `anthropic-beta` header. C# and Go call the field `Display`, and they capitalize `Thinking` and `Tools` too.

**3.** A harness, the code driving the tool loop, reminds Claude Sonnet 5.5 to update the user whenever the turn goes quiet. It repeats the reminder without limit and strips old reminders from later requests. Name both faults.

*Answer.* Reminders should end after two or three when the turn stays quiet, because the model can read frequent harness text after tool results as possible prompt injection. Sent reminders should also stay in the conversation history, which keeps the prompt cache and preserved thinking intact.

**4.** A travel support bot on Claude Sonnet 5.5 quotes a baggage fee from training knowledge although it has a search tool. Its prompt says "only use tools when strictly necessary." What is the order of repair?

*Answer.* Delete that phrase first, along with similar wording such as "minimize tool calls." Then add a system prompt instruction to use the search tool for details that may have changed, such as what is allowed, required, or charged. Support and research products depend most on this fix.